# Drawing Zoom Video SDK frames with GTK and Cairo

Among the ways to render raw video that the Zoom plugin's Video SDK Linux guide presents (in Anthropic's knowledge-work-plugins repository) are Qt, labelled recommended for cross-platform work, GTK with Cairo, and SDL2, labelled lightweight. All three example renderers implement `IZoomVideoSDKRawDataPipeDelegate` and override `onRawDataFrameReceived(YUVRawDataI420* data)`, which delivers a YUV420 frame, and `onRawDataStatusChanged(RawDataStatus status)`.

The GTK example, `GtkVideoRenderer`, is built around a drawing area. Its constructor attaches to that widget's `"draw"` signal through `g_signal_connect`, supplying a static callback, `on_draw_static`, that forwards to the member function `on_draw`. The frame callback writes an RGB buffer and the draw handler reads it, so both take a lock on the same `std::mutex`.

Once a frame is converted, the renderer asks for a redraw on the main thread:

```cpp
g_idle_add([](gpointer user_data) {
    gtk_widget_queue_draw((GtkWidget*)user_data);
    return G_SOURCE_REMOVE;
}, drawing_area_);
```

The painting itself is done with Cairo inside `on_draw`:

```cpp
cairo_surface_t* surface = cairo_image_surface_create_for_data(
    rgb_buffer_,
    CAIRO_FORMAT_RGB24,
    width_, height_,
    cairo_format_stride_for_width(CAIRO_FORMAT_RGB24, width_)
);

int widget_width = gtk_widget_get_allocated_width(widget);
int widget_height = gtk_widget_get_allocated_height(widget);

cairo_scale(cr,
           (double)widget_width / width_,
           (double)widget_height / height_);

cairo_set_source_surface(cr, surface, 0, 0);
cairo_paint(cr);

cairo_surface_destroy(surface);
```

The handler wraps the RGB buffer in a `CAIRO_FORMAT_RGB24` surface, scales it to the widget's allocated size, paints it, and destroys the surface before returning `TRUE`.